**`POST /v1/messages/batches`**

In the Claude API's beta Message Batches API, `POST /v1/messages/batches` is the endpoint that creates a Message Batch. A call to it sends a batch of Message creation requests, so several requests to create Messages travel together as one batch. The operation is titled "Create a Message Batch," and its path carries no batch identifier.

```
POST /v1/messages/batches
```